**Getting a diagram in the chat, or turning that off**

An operations planner has been copying Claude's numbers into a spreadsheet just to see them as a bar graph. In Claude Desktop on third-party (3P) 19.9903.0 or later, she can ask for the picture in the conversation. Claude can draw charts, diagrams, and question forms there without an approval prompt, and each drawing appears in a frame that the app serves itself.

Her administrator, who prefers a text-only rollout, might assume that `disableNonessentialServices` covers drawings. It doesn't: with that key set to `true`, drawings still work. To turn them off, he adds this tool name to `disabledBuiltinTools` in managed configuration:

```
mcp__visualize__show_widget
```

In an organization managed from the Enterprise Admin Console, Claude doesn't draw if the organization is HIPAA-ready.